# Zoom Apps symptom guide: three faults and their fixes

The zoom-apps-sdk skill of the partner-built Zoom plugin, found in anthropics/knowledge-work-plugins, keeps a list titled "Critical Gotchas (From Real Development)" for web apps that run inside the Zoom client. Three entries from that list are compared here by situation, cause and remedy.

| Situation | Cause given by the skill | Remedy |
|---|---|---|
| `drawImage` or `drawWebView` fails in camera mode | Camera mode uses CEF, which takes time to initialize, and the call may have come too early | Retry with exponential backoff |
| Sessions break silently | Zoom's embedded browser requires specific cookie settings | Set `SameSite=None` and `Secure=true` |
| ngrok was restarted during local development | Free ngrok URLs change on restart | Update 4 places in the Zoom Marketplace |

Camera mode is the rendering mode used for virtual camera overlays. The skill calls its fault a race condition, since the outcome depends on timing: a drawing call may fail when it runs before CEF is ready. Exponential backoff means repeating the call with a longer wait after each failure.

The cookie fault stands out because nothing announces it. A developer whose Zoom App loses sessions without an error should check both cookie settings.

For the ngrok case, the four Marketplace entries are the Home URL, the Redirect URL, the OAuth Allow List and the Domain Allow List. All four must be changed. A paid ngrok plan provides a stable subdomain, and the skill names it as an option worth considering.